# Glossary: six terms behind a pull request in Claude Managed Agents

**`github_repository` resource.** A session resource that places a GitHub repository in the session's container. The agent may read, edit, commit and push there. Its reach stops at the filesystem and git, so on its own it cannot produce a pull request.

**`bash` tool.** The route for the agent's `git` work on the mounted repository, including commits and pushes.

**`authorization_token`.** The repo clone token, set on the repository resource. It is the credential behind `git push`, and it is separate from MCP authentication.

**Git proxy.** An Anthropic-side relay for `git pull`, `git push` and GitHub REST calls aimed at the attached repository. It inserts the `authorization_token` after the request has left the sandbox.

**GitHub MCP server.** The extra access an agent needs, beyond the mounted repository, to generate pull requests. It provides the `create_pull_request` tool.

**Vault.** The place where the GitHub MCP OAuth credential is stored. A session attaches it with `vault_ids`, and its credential authenticates the MCP tools.

Put in order, the terms describe one workflow:

| Step | What the agent does | Mechanism | Credential |
|---|---|---|---|
| 1 | Edits files | Mounted repository | None |
| 2 | Pushes a branch | `bash`, via the git proxy | `authorization_token` |
| 3 | Opens the pull request | MCP `create_pull_request` | OAuth credential in the vault |

Steps 1 and 2 belong to the repository resource. Step 3 belongs to the GitHub MCP server.